By default, `/v1/organizations/workspaces/{workspace_id}/rate_limits` in the Claude Rate Limits API puts a rate limit group in `data` only if the workspace overrides something in it. A group left out has no workspace override at all. Omission does not mean unlimited: the organization-level limits for that group apply to the workspace through inheritance. Anthropic's sample workspace response has no `batch` entry, for instance, so that workspace inherits the organization's limits for the group.